**Q: My refusal handling works for single Claude calls. Where do I find out what a refusal looks like in batch jobs or agents?**

Claude Platform covers this in its Refusal responses reference, part of the refusals and fallback documentation. A refusal is a request that Claude declines, and that reference describes three things about it: the fields it contains, when it arrives, and how it shows in four specific settings. Those settings are batches, threads, compaction, and Managed Agents. If you are extending a handler from single calls to batches or Managed Agents, read the entry for that setting before you reuse your parsing logic. The same reference is the place to confirm which fields your existing code should read.

The address is https://platform.claude.com/docs/en/build-with-claude/refusals-and-fallback/reference/responses.